Tariq, a platform engineer at a travel company, is moving from a single Redis server to a sharded setup. He wonders whether the several keys that make up one agent conversation will end up scattered across the cluster.

His service stores transcripts with the reference Redis `SessionStore` adapter from the Claude Agent SDK for TypeScript examples. A session's main transcript is a list under a key of this form, and subagent transcripts add a `:{subpath}` suffix:

```
{prefix}:{projectKey}:{sessionId}
```

In that scheme the braces only mark placeholders. On Redis Cluster, keys that share the same `{projectKey}:{sessionId}` prefix should hash to the same slot. Tariq achieves this by wrapping that shared part of the key in literal `{...}` hash tags in his copy of the adapter. The advice applies only when using Redis Cluster. The adapter is reference code to copy and adapt, not maintained as production code.